Someone who wants a dashboard, prototype, document or small interactive tool from Claude can get it by making a request and describing what should appear in it. Revisions follow once the first version is in hand, and they are asked for in plain language. The thing produced this way is called an artifact, and this ask-then-revise process is how Kevin Martin's December 16, 2026 article "How the Claude Code team uses Artifacts" explains getting started.